**Status 429 after retesting a telemetry destination**

A 429 status can appear when the same telemetry destination is tested twice in less than 10 seconds through the Claude API. For example, someone who runs a test and repeats it three seconds later may receive 429 instead of a test result. Leaving a 10-second gap between tests of a destination is the rule for Test a Telemetry Destination, the beta organization endpoint at `/v1/organizations/telemetry_destinations/{destination_id}/test`.